**Q: Our desktop agent is standardizing on Claude Opus 5.6. Which platforms does that leave open for the SDK computer toolset?**

Five remain open: the Claude API, Claude Platform on AWS, Claude Models on Google Cloud (Anthropic managed), Claude Models on Google Cloud (Google managed) and Microsoft Foundry (hosted on Anthropic). On those, Claude Opus 5.6 supports both the computer toolset and the browser toolset of the Python and TypeScript SDKs, in beta through the Messages API.

Two platforms drop out. Neither Amazon Bedrock nor Microsoft Foundry (hosted on Azure) lists Claude Opus 5.6 for the toolsets. If you need an Opus model on either of them, both list Claude Opus 5.5, Claude Opus 5 and Claude Opus 4.8.